`requester_account_id` and `admission_arm` are two optional fields on the `claude_insights_report_triggered` activity, which the Claude Compliance API returns from `GET /v1/compliance/activities` when a Smart Report (an aggregate usage analysis) is started. `requester_account_id` holds the ID of the member who triggered the report, such as "user_01HX...". `admission_arm` tells how that member was admitted, and its values are `"admin"`, `"delegate"` and `"unspecified"`. A delegate is a member allowed to run reports on a limited scope. Events recorded before each field existed do not have it set.